**Q: Firewall admin here. Which hosts do embedded videos in Claude Desktop on 3P artifacts need?**

Embedded videos are controlled by the managed-configuration key `artifactsEmbeddedVideosEnabled`, which lets artifacts play videos from YouTube, Vimeo, Loom, and Google Drive. Each player loads straight from its own site, so the firewall has to let those sites through. Allow these four hosts:

- `www.youtube-nocookie.com`
- `player.vimeo.com`
- `www.loom.com`
- `drive.google.com`

Note that the YouTube entry is `www.youtube-nocookie.com`, and the Vimeo entry is the `player` subdomain. Those four are not the whole list: you also need to allow the hosts that serve each site's videos.